A problem that returns after its CAPA (corrective action) was closed is a materially different finding from one seen for the first time, and it changes the next steps. Whether the previous fix held is therefore treated as the most valuable single line in the chain. To capture it, the search for the same problem starts on its own as the NCR (nonconformance report) is written, even during the Gate 1 pause for owner confirmation, since detection is the only moment anyone is looking. This is step 3 of `inspection-to-capa`, a Claude for Manufacturing skill.